**Do I have to get a second API key issued just to turn `claude_proj_` IDs into readable names?**

No extra key is needed. When a Usage and Cost Analytics API report lists a project ID beginning with `claude_proj_`, call Get Chat Project Usage in the Claude Enterprise Analytics API and authenticate with the Analytics API key that produced the report. In the response, the entry whose `project_id` equals the report row's `claude_project_id` holds the name in `project_name`. Get Chat Project Usage can leave a project unnamed, so give your code a fallback, such as printing the ID. This endpoint is the one for `claude_proj_` IDs; IDs beginning with `chan_` go to Get Project Usage. Grouping reports by project is in beta, for Claude Enterprise organizations with access to project tags.